An internal bug tracker at Ravi's company has a button that opens VS Code with the ticket text already filled in as a prompt for Claude. It works for short tickets, but tickets with long stack traces pasted in are now turned away.

The button builds a `vscode://anthropic.claude-code/open` link for the Claude Code VS Code extension. Version 2.1.333 (November 30, 2026) changed these links to refuse prompts over 5,000 characters. An oversized prompt is refused, so the tool that generates the link has to keep it short enough. Ravi changes the button to count characters and keep the prompt at 5,000 or fewer, for example by sending the ticket title and summary and leaving out the full trace.